Fourteen Claude models can drive a browser that a developer's application runs. The Opus options are `claude-opus-5-6`, `claude-opus-5-5`, `claude-opus-5`, and `claude-opus-4-8`. Sonnet contributes `claude-sonnet-5-6`, `claude-sonnet-5-5`, and `claude-sonnet-5`, while Haiku has `claude-haiku-5-5`. Fable is covered by `claude-fable-5-2`, `claude-fable-5-1`, and `claude-fable-5`, and Mythos by `claude-mythos-5-2`, `claude-mythos-5-1`, and `claude-mythos-5`. Together these are the supported models for the Claude Platform browser use tool.